**Test connection** and the circuit breaker's recovery checks in Inference hooks, a Claude Enterprise feature, each send only a prompt to the AI security server. The recovery checks are the ones sent after the breaker trips. As a result, a server built purely for the beta file checks must return an allow or deny verdict for prompts too. When the server doesn't answer the recovery prompt, the breaker remains tripped until someone turns **Enforce verdicts** back on.